**Strict sandbox mode in Claude Code**

Strict sandbox mode turns off the retry that Claude Code otherwise permits for sandboxed commands. Sandboxing has the operating system limit which paths Bash commands can write to, but by default a sandboxed command can be retried outside the sandbox. That retry can be approved with no prompt by an allow rule or by `bypassPermissions` mode. With strict sandbox mode on, the retry outside the sandbox isn't available.